**Calling Claude through bedrock-runtime: where does the progress updates beta flag go?**

Put it in the request body, inside the `anthropic_beta` array:

```json
{
  "anthropic_beta": ["thinking-display-updates-2026-08-18"]
}
```

Progress updates are the short notes that supported models, such as Claude Opus 5.5, write between tool calls as `thinking` blocks. The beta is named `thinking-display-updates-2026-08-18`, and the body array above is the way to send it on Amazon Bedrock's bedrock-runtime.

The feature has beta status everywhere it is offered: the Claude API, Amazon Bedrock (including bedrock-runtime), Claude Platform on AWS, Claude Models on Google Cloud in both the Anthropic managed and Google managed forms, and Microsoft Foundry.